Crossword fans who get stuck on a cryptic clue can tap "Show the logic" in a puzzle app. With thinking on, Claude Opus 4.6 filled that view without any extra setting. On Claude Opus 5.6 the view opens blank.

The defaults differ. Claude Opus 4.6, 4.5 and 4.1 summarize their reasoning by default whenever thinking is on. Claude Opus 5.6 always thinks, but its `thinking` blocks, the response items that carry reasoning, come back empty unless the request asks for summaries. The change produces no error.

Passing this `thinking` value in Python brings reasoning summaries back:

```python
thinking = {
    "type": "adaptive",
    "display": "summarized",
}
```

With `"summarized"`, summaries of progress updates (longer text between tool calls) are mixed in with the reasoning summaries. All of them are meant for display only, since they don't reproduce what the model originally wrote.